# Design note: gating a deploy tool when checks run as Claude async tools

**Context.** Our release agent uses the Claude Messages API with `claude-opus-5-6` and two custom tools, `run_checks` and `deploy`. Checks take minutes, so we answer `run_checks` through async tools (available on Claude Opus 4.8 and newer): a first `tool_result` says the work is running, and a later one carries the outcome.

**Problem.** The model goes on working while `run_checks` is open. It can therefore call `deploy` before the checks have passed. The same exposure applies to a payment tool or to any step that awaits an approval.

**What `status` tells us.** The field on a `tool_result` block has three possible values:

- `running`: the call is in progress and can receive further results.
- `completed`: the call is over. Leaving out both `status` and `is_error` has this meaning too.
- `failed`: the call is over and ended in an error, matching `is_error: true`.

These values describe the state of a tool call. We write them into the conversation for the model to read, and we will not depend on that reading to protect production.

**Decision.** The application enforces the order.

1. Our job tracker stores the real outcome of each check run.
2. When `claude-opus-5-6` calls `deploy`, the handler consults the tracker before doing anything.
3. With no passing run recorded, the handler does not deploy. It answers with `status: "failed"` and text such as "Deploy refused: checks have not passed." It omits `is_error`, since a block can't have both fields.
4. With a passing run recorded, the handler deploys and reports the outcome.

A human approval would be checked in the same handler, against our own record of it.